Hotel guests using a PHP lobby kiosk will walk away long before a slow answer arrives. The developer wants the kiosk to stop waiting on Claude after 20 seconds, while a staff-facing shift summary may take a full minute.

Unless told otherwise, the Anthropic PHP SDK lets a non-streaming request run for 10 minutes before it times out. The `timeout` request option replaces that figure, and its unit is seconds. It can be the client-wide default or be given on one request:

```php
use Anthropic\Messages\Model;
use Anthropic\RequestOptions;

// All requests: 20 seconds
$client = new Client(requestOptions: RequestOptions::with(timeout: 20));

// This request only: 60 seconds
$summary = $client->messages->create(
    maxTokens: 1024,
    messages: [['role' => 'user', 'content' => $shiftNotes]],
    model: Model::CLAUDE_OPUS_5_6,
    requestOptions: RequestOptions::with(timeout: 60),
);
```